Nobody touched the coordinator agent that assembles quotes for a home-renovation marketplace, yet every attempt to start a session with it fails with a `400`. Earlier that morning, a teammate halted the materials-pricing agent that the coordinator lists as a subagent.

The two events are linked. While an agent on a self-hosted Claude Managed Agents server is paused, its new sessions, messages, and tool confirmations get a `400` error whose `error.details.error_code` is `agent_paused`. New sessions of a coordinator that lists the paused agent as a subagent get the same error.

The marketplace's backend can read `error.details.error_code` and, on `agent_paused`, tell users that quotes are temporarily unavailable, because new work is refused until the agent is unpaused. Tool results are the exception: the server still accepts them during the pause, unless the request also has an interrupt.